A studio producer at a game company is drafting the message that will have Claude turn playtest call transcripts into tasks. Her team's tracker has one board for engineering and another for art, and she isn't sure what the channel's tracker link is allowed to do.

Two checks apply before she sends the request to Claude Tag. The first concerns the connection: she should ask Claude to file tickets only if its tracker connection in that channel is able to create them. If it can't, ticket filing stays out of the request. The second concerns the destination: when there is more than one board, the request should name the one to use. Assuming the connection can create tickets, she might write, "For each transcript posted here, list the decisions and action items and file the tickets on the engineering board."